"Our issuer address doesn't answer from outside the office. Does that rule us out?" asks the developer of a radio station's playlist-blurb writer, which calls the Claude API. The station's identity server does expose one public file: its list of signing keys.

Workload Identity Federation (WIF) works here through the `explicit_url` mode. The developer registers the federation issuer with this `jwks` value:

```json
{ "type": "explicit_url", "url": "https://..." }
```

Anthropic downloads the key set (JWKS) directly from `url`. It never connects to `issuer_url`, which serves only as a string compared against the JWT's `iss` claim. The mode therefore fits an identity provider with no discovery document, or one whose discovery is internal-only.

The `inline` mode, where the keys are supplied at registration, treats `issuer_url` the same way: it is used for the `iss` comparison and not for fetching keys.